`client.messages.stream(..., output_format=Order)` delivers structured output as a stream in the `anthropic` Python SDK 1.x, where `Order` is a type such as a Pydantic model. The helper handles the same structured-output types as `parse()`. Calls written as `messages.parse(..., stream=True)` or `beta.messages.parse(..., stream=True)` migrate to it, because 1.x removed that `stream` argument, which never streamed.

```python
with client.messages.stream(..., output_format=Order) as stream:
    message = stream.get_final_message()
if message.stop_reason != "end_turn":
    raise RuntimeError(f"No structured output: {message.stop_reason}")
order = message.parsed_output
```